**Steps 3 to 5: the prompt edits in the first `hillclimb` search**

Steps 3 through 5 of Anthropic's first tau2-bench retail search with the Claude API skill's `hillclimb` command were prompt edits, proposed after the move to Claude Sonnet 5 at `low` effort. None produced a durable gain.

- **Order lookup after login:** 79.8% at selection, 74.3% on fresh runs, left in as cost-neutral.
- **Transfer to a human only when asked:** 3 cases fixed, 10 broken, reverted.
- **Third edit:** not run, since its predicted gain of 0.5 tasks was under the 2-task adoption gate.